**Fixing a Skills catalog that reads old property names**

A small legal-tech team lists its Agent Skills on an internal PHP page, with each Skill's title and a date computed from its version number. After an SDK upgrade, the code no longer finds those properties.

Version 0.45.0 of the Anthropic PHP SDK (2026-08-31) changed them in the beta Skills service, `$client->beta->skills`:

| Before | Since 0.45.0 |
|---|---|
| `displayTitle` | `displayName` |
| `latestVersion` | `latestVersionID` |
| `Version*Response` classes | `Anthropic\Beta\Skills\Versions\SkillVersion` / `DeletedSkillVersion` |

The first two are properties of `BetaSkill`, the Skill object, and `displayName` is also the new name of the `create()` parameter. A `SkillVersion` is addressed by its `id`, which has the form `skver_…`. The Unix-timestamp `version` property was removed, so the page can no longer compute a date from it, and lookups have to use the `id`.